**Organization-scoped personal and service account keys in the Anthropic Terraform provider**

Some personal keys and service account keys are scoped to the organization and not to a single workspace. The Anthropic Terraform provider handles such a key as an organization-level credential, unless the provider block sets `workspace_id`. When the block does set it, the key acts in the workspace that `workspace_id` names, and it can also manage the organization resources that accept it. If the key can't use the named workspace, the provider stops with an error.